An Anthropic workspace webhook fires for every session in the workspace, not only the sessions your code started. If other agents, scripts or teammates share the workspace, each `session.status_idled` event of theirs hits your endpoint too. The setup guide for the Linear × Claude Managed Agents quickstart in anthropics/claude-quickstarts says the handler must filter: call `sessions.retrieve(id)`, check for your own `metadata` keys, and return 204 for anything that isn't yours.